Claude Models on Google Cloud (Anthropic managed) shares its data retention policy with the first-party Claude API. Zero data retention (ZDR) can be had on request by contacting your Anthropic account representative. HIPAA readiness, which safeguards protected health information, applies to the eligible features that this platform supports. The words "Anthropic managed" matter: on Claude Models on Google Cloud (Google managed), the cloud provider is the data processor and its own documentation describes the equivalent controls.